Devon manages projects and has linked several work services to Claude as connectors. He'd like Claude Cowork to move faster with fewer check-ins, but he wonders whether that also loosens what Claude may do inside those services.

It does reach them: Cowork's **Automatically approve** and **Skip all approvals** modes both apply to connectors. Devon's lever is tool permissions, which he can set to choose what Claude can use in each connector. One exception matters. In Skip all approvals, tools set to **Needs approval** run without asking him, so that setting provides no checkpoint in that mode, and the mode can put his data at risk. On accounts where Chat and Cowork are separate options, he chooses the approval mode from the picker below the message box, where these two are labeled **Auto** and **Skip**.